Used by itself, IP allowlisting (beta) limits the addresses from which a key works and leaves the key's lifetime untouched. A Claude Platform organization is safer when it adds one of two measures: a short key expiration, or a move to Workload Identity Federation, which replaces keys with short-lived tokens. Note that in a Claude Enterprise organization, an Enterprise Admin API key doesn't expire.